Super-resolution microscopy, genome assembly methods, high-dimensional readouts and combinatorial perturbation methods each answer a shortcoming of an existing tool. In order, those shortcomings are the diffraction limit in microscopy, the inability of DNA synthesis to make complete genomes, the precise input but imprecise output of genetic screens, and the use of single-gene knockouts although networks are complex. Reading such limits as research opportunities is the idea behind "Identify Technology Limitations", Intuition Pump #2 in the scientific-problem-selection skill of Anthropic's Bio-Research plugin.